**Does Bondery's reach-out skill mix overdue contacts and date reminders into one combined list for the week?**

It keeps them apart. The reach-out skill in the Bondery plugin for Claude shows who to contact this week, and it presents two separate lists. One holds overdue keep-in-touch contacts, the people you are overdue to get in touch with. The other holds upcoming important-date reminders. Because reach-out is read only, viewing these lists leaves your Bondery records unchanged. The skill serves one of the uses named in Bondery's marketplace listing, knowing who to reach out to.